Should a customer's orders sit inside the customer's record, or should each order be stored separately? Daniel, a software architect at an online furniture shop, faces that choice while adding a returns feature to a system built on Couchbase, and he wants the answer to reflect the data the shop already holds.

The `couchbase-data-modeling` skill, one of four skills in the Couchbase plugin for Claude, covers this kind of decision. Its description in the Claude marketplace says it will "Design document models, choose document boundaries, and pick access patterns for Couchbase." Daniel's question about where one record ends and another begins is a question of document boundaries.

The skill is grounded in real cluster data via the Couchbase MCP server, the plugin component that connects to a live cluster. Its description says to use it whenever the user asks about a document model, as Daniel is doing.